Halfway through building a Mac app that helps genealogists transcribe old family letters, a developer has registered the app in the Claude Console and copied an ID beginning with `clid_`. She has started sketching Swift code that fetches a challenge, proves the app is untampered and refreshes tokens, and she is unsure where the ID belongs.

That code is unnecessary. The Swift-side configuration for App Attest, which authenticates iOS and macOS apps to the Claude API without a shipped API key, happens in the Claude for Foundation Models Swift package. She passes the app integration's client ID to `.appAttest(clientID:)`, and the package attests the device with Apple's `DCAppAttestService` and requests new tokens as they expire. Her Xcode target also needs the **App Attest** capability under **Signing & Capabilities**.

The package is in beta: it requires the OS 27 betas, and APIs might change. Hardware without a Secure Enclave cannot attest.